**Q: I remember the usage-credits row in Claude Code `/usage` only appearing after you'd spent something, and never on Team plans. Now I see it at 0%. Did I get charged?**

A 0% reading means you haven't spent any usage credits yet. What you remember is the behavior before Claude Code v2.1.236, when the row was limited to Pro, Max, and Ultra plans and a row with a spend limit was hidden until your first spend.

From v2.1.236 on, Team and Enterprise users get the row too. If you have a spend limit, it shows up the moment usage credits are on and stays at 0% until you first spend some.